**Managed Agents vault credential: header or body injection?**

Header only, provided the service reads its key from a header. Check that first. For an environment variable credential in a Claude Managed Agents (beta) vault, `injection_location` controls which parts of an outgoing request get the real secret in place of the sandbox's placeholder. The recommended value is:

```json
{"header": true, "body": false}
```

Request bodies are often assembled from content the agent has read, so a key placed there is more exposed. The check matters because a service that looks for the key in the body would get the placeholder under this setting and reject the request.